**Q: What did the claims agent in Anthropic's cost optimization cookbook cost before any tuning?**

In the Claude Cookbook guide "Cost Optimization on the Claude API" (published August 9, 2026), the unoptimized insurance-claims agent cost about $0.29 per task. It ran on the Claude API with Opus at `effort=high`, a full tool loop, no prompt caching and no context management. It got all ten human-labeled claims right, using 36 turns and $2.9063 in total ($0.2906 per task). Individual claims took three to five turns and cost between $0.2355 and $0.4194. That run became the baseline: later optimizations had to come in under roughly $0.29 per task and still score 10/10. Model outputs are nondeterministic, so rerunning the notebook may give different numbers.